Deleting a crypto accounting record is not something Claude can do through the Breezing connector. Destructive actions are kept in the dashboard of Breezing, the crypto accounting software behind the connector, so a user who needs one has to carry it out there. This limit stands alongside another one stated in Breezing's Claude marketplace listing, which is that the connector cannot move funds.